**Domain verification for Claude SSO**

Domain verification proves that an organization owns its company domain. Once the domain is verified, single sign-on (SSO) can be configured for Claude accounts with that domain, on Team plans, Enterprise plans and Claude Console organizations. Verification by itself has no impact on existing users' ability to access Anthropic's products. End users' access is affected only after SSO has been set up and explicitly enforced.